Suppose a clinic student notices a mistake in a client contact that was logged earlier. Under Anthropic's legal-clinic plugin for law school clinics, the earlier text stays as written, and the student adds a fresh entry that points back to it and states the correction. The stated rationale is that a log keeps its integrity only if its history is not rewritten. This append-only rule, which rules out editing past entries, belongs to `/client-comms-log` in the claude-for-legal GitHub repository.